**Q: My pass/fail script fails the post-fix run whenever `input_transformations` is non-empty. Too strict?**

Yes, for Arm 3 of the three-arm protocol, which is the fixed harness rerun with `drop_block` to validate a preserved-thinking migration. The Claude API applies two checks to a replayed `thinking` block on models such as Claude Mythos 5.2. One requires the system prompt, tools and earlier messages to match what the block's `signature` recorded. A separate model check decides whether the current model can read the block at all.

The zero target covers only `prefix_binding_mismatch` entries, which come from the first check. Have your script fail on those and tally model-check entries in their own count. The other Arm 3 condition is a score within noise of Arm 1, your existing baseline.